The Merchkit plugin for Claude, which connects Claude to a live product catalog, provides eight tools named for attributes and attribute classes. Four are named for attributes:

```
create_attribute
get_attribute
list_attributes
update_attribute
```

The other four are named for attribute classes:

```
create_attribute_class
get_attribute_class
list_attribute_classes
update_attribute_class
```

All eight names appear in the tool list of Merchkit's Claude marketplace listing.